**What the Python `@tool` decorator forwards**

The `@tool` decorator in the Python Claude Agent SDK defines a custom tool and forwards exactly two keys from the handler's return dict: `content` and `is_error`. A `structuredContent` key, the JSON object that TypeScript handlers can set on a result, is not passed through. To send JSON to Claude from an `@tool` handler, serialize it and return it in a text block.

```python
import json

# inside an @tool handler
return {"content": [{"type": "text", "text": json.dumps(data, indent=2)}]}
```